**Our admin wants to accept the Platform Zero Data Retention terms today just to get the paperwork out of the way. Any downside?**

Yes, the timing has real effects. Accepting the Platform Zero Data Retention terms too early can give zero data retention (ZDR) to end customers, meaning your own customers, who aren't eligible for it. On the models that the eligibility check covers, those customers must be on standard data retention.

Before anyone accepts, review how to separate eligible traffic from other traffic on Claude Platform. Your company gets Anthropic's eligibility list only after accepting, which can make it tempting to hurry, but the review of traffic separation should still come first.